`platform.claude.com/keys/workload-identity`, the Claude Console's Workload identity page, has an **Issuers** tab for editing federation issuers that already exist. An issuer made with the **Microsoft Entra** tile of the **Connect workload** wizard needs such an edit before Azure managed identities use it: the wizard sets `max_jwt_lifetime_seconds` to `7500` and has no field to alter it during creation. Raise the value to `86400` on that tab, or update the issuer through the Admin API. The higher limit lengthens the time a leaked Entra token can be exchanged.